**Q: Beyond counting rows and criteria, does the clinical-trial-protocol skill check the draft for consistency?**

It does, in the Step 2 (Protocol Foundation) quality checks of the anthropics/healthcare skill. One check confirms that the synopsis table matches the objectives/endpoints table. Two more tie the draft to the skill's own Phase 1 research: the study design rationale must reference those findings, and the background section must draw on that research extensively. "Phase 1" here means the skill's earlier research phase. A further check verifies that intervention-specific terminology is used correctly, since the skill handles both medical devices and drugs.